Replacement of the whole request body is what happens in TypeScript and C# when you add an end customer's `user_profile_id` manually on an earlier SDK for Amazon Bedrock `bedrock-runtime`. So repeat all of the request's fields next to the ID. The SDK forms the URL from `model` and, on a streaming request, `stream: true`, which means those must stay exactly as they were. The options that behave this way are `MessageCreateParams.FromRawUnchecked()` in C# and `body` in TypeScript.